**What a Plugins API delete removes**

`DELETE /v1/organizations/plugins/{plugin_id}` in the Claude Enterprise Plugins API has taken effect by the time it returns: the plugin, its versions and their files are gone from every read, and members are no longer served it. For an organization-owned plugin, the installation settings, which control who can use it, are removed along with it. For a member-owned plugin, the shares its owner granted are withdrawn, and the plugin disappears for the owner too.